A Rust tool that asks Claude for a long document and writes it to a file needs the whole message and none of the intermediate events. With `params.max_tokens(64000)`, the limit exceeds 21,333, so `create()` in the Claude API Rust SDK fails before sending under the default timeout. The way around this is to stream without a loop: add `accumulate()` so that the stream assembles the message, then collect the result with `final_message()`.

```rust
let mut stream = client
    .messages()
    .create_stream(params.max_tokens(64000))
    .accumulate()
    .await?;
let message = stream.final_message().await?;
```